**Troubleshooting: sarcastic tweets are labeled positive in a Claude sentiment prompt**

**Symptom.** A prompt asks Claude to classify tweets as positive or negative, and a sarcastic tweet ends up with the wrong label.

**Cause.** Sarcasm is a corner case for this task, meaning an input where the obvious reading is wrong. Take "Yeah, sure, that was the best movie I've seen since 'Plan 9 from Outer Space'". The words sound like praise, but that film is famously terrible, so the tweet is negative.

**Fix.** Add examples to the prompt so that Claude sees exactly how to respond. Every example needs three elements:

- a clear introduction, such as "Here is a example input with an ideal response"
- XML tags that give it structure, such as `<sample_input>` and `<ideal_output>`
- concrete content that demonstrates the behavior you want

For the sarcasm case, put a line of context ahead of the example to tell Claude what to watch for:

```
Be especially careful with tweets that contain sarcasm.
For example:
<sample_input>
Oh yeah, I really needed a flight delay tonight! Excellent!
</sample_input>
<ideal_output>
Negative
</ideal_output>
```

The first line names the hazard, and the tagged pair shows a cheerful-sounding complaint about a flight delay matched with the label `Negative`.

**Going further.** Nothing limits the prompt to a single pair. Supplying multiple examples is known as multi-shot prompting, and it fits tricky scenarios such as sarcasm detection. The movie tweet above can serve as a second pair, also labeled `Negative`.